**Q: I'm new to RAG and keep seeing "situating context" in Anthropic's cookbook. Is it a summary of the whole file? I can't picture what it looks like.**

It describes one chunk, not the whole file. A situating context is a short description of what a chunk contains and where it fits in its document, generated by passing Claude both the chunk and the full document.

The Claude Cookbook guide "Enhancing RAG with Contextual Retrieval" (September 13, 2024) shows a sample run on a piece of code. The output was 76 tokens long and began: "This chunk contains the module documentation and initial struct definition for a differential fuzzing executor." It went on to say that the chunk introduces the `DiffExecutor` struct, which wraps a primary and a secondary executor to run them sequentially with the same input.